**Adding emoji reactions with the Linear GraphQL API**

*Q: Thumbs-up on a Linear comment: I paste the 👍 character into the `emoji` field, yes?*

Send the shortcode instead. In the `reactionCreate` mutation, `emoji` is the shortcode, so a 👍 is written `"+1"`. The API reference in the linear-api skill, part of the Linear plugin in anthropics/claude-tag-plugins, shows that a reaction can target a comment, an issue or a project update, identified by `commentId`, `issueId` or `projectUpdateId` respectively. For your case that means `commentId`. To remove a reaction, call `reactionDelete(id)`.

```
reactionCreate(input: {commentId | issueId | projectUpdateId, emoji})
reactionDelete(id)
```